If a computer use integration starts receiving 400 errors after moving from Claude Fable 5.1 to Claude Fable 5.2, look at which tool version its requests declare. Amazon Bedrock is the single platform where Claude Fable 5.2 doesn't reject the earlier version. Everywhere else, including the Claude API, Claude Platform on AWS, Google Cloud and Microsoft Foundry, the 400 error is the model's response to the tool named `computer_20251124`.